**Once the subpoena triage is written up in the Litigation Counsel plugin, what comes next? Does it point me anywhere?**

It does. The last step of the subpoena-triage skill in anthropics/claude-for-legal is a handoff to other commands, each with its own condition:

- `/legal-hold --issue` applies if a legal hold is not already in place.
- `/matter-intake` applies if the subpoena's materiality warrants it.
- `/matter-briefing [slug]` applies if it is a party subpoena in an existing matter.

A party subpoena is one where the company is itself a party to the litigation. To learn whether a hold exists and whether a related matter is on file, Claude relies on the matter log, `_log.yaml`, which it loads earlier in the triage.